Oskar, a freelance translator, built a bot so that he could reach Claude Code from Discord, but every message it receives arrives blank.

He skipped a switch. Setup of the Discord plugin for Claude Code begins in the Discord Developer Portal: click **New Application**, name it, open **Bot** in the sidebar and give the bot a username. On that same Bot page, under **Privileged Gateway Intents**, **Message Content Intent** must be enabled. Without it, the bot receives messages with empty content, which is exactly Oskar's symptom.

The Bot page is also where the bot token comes from, the value that the plugin's server needs later in setup. Under **Token**, pressing **Reset Token** generates it. Discord shows the token only once, so Oskar has to copy it right away and keep it for the configuration step.